"Native Meeting SDK Multi-Platform Delivery," a use case in the partner-built Zoom plugin for Claude, defines a skill chain, meaning an ordered list of the plugin's skills. Six skills appear in it, in this order:

1. `meeting-sdk`
2. `meeting-sdk/android`
3. `meeting-sdk/ios`
4. `meeting-sdk/macos`
5. `meeting-sdk/unreal`
6. `oauth`

The root Meeting SDK skill opens the chain, four platform skills follow, and `oauth` closes it.